# Design note: which tool calls go async in a build agent

Our agent uses the Claude Messages API with a `run_build` tool whose duration varies from seconds to minutes. Async tools, which need no beta header of their own, let us answer a call with a `tool_result` of `status: "running"` and send the output later. The tool's definition carries no async setting, so the choice is ours on each call.

## Options

1. **Always running.** Every `run_build` call gets a running result. Quick builds pay for it, since a later result usually costs another request and response.
2. **Running after a short delay.** We give the build a few seconds and send a running result only if it hasn't finished.
3. **Claude chooses.** We add an input of our own, such as `run_in_background`, and follow its value.

## Choice

We take option 2. A build that ends within the delay gets one first result marked `completed` or `failed`. Any tool that the application runs may answer that way, and such a call is not async and doesn't depend on the wait tool, which Claude calls when it has nothing to do or say until a result arrives.

Slower builds do produce running results, so we declare the wait tool from the first request onward:

```json
{ "type": "wait_20261101", "name": "wait", "max_wait_seconds": 600 }
```

## Consequences

Each first running result is one short statement that the build is still running, with its job ID for our cancel tool. Logs go in late results.

Our code enforces the limit on each wait, using whichever is lower of 600 and Claude's `timeout_seconds`. That doesn't cap the build, because Claude may call `wait` repeatedly. To give up on a build that never finishes, we end its call, for example with a `failed` result whose `content` is non-empty text.